**Q: Which tools come with the SandboxAQ plugin for Claude?**

The SandboxAQ listing in the Claude marketplace names seven:

1. AQCat
2. AqpotencyPotency
3. AqpotencyScreen
4. AqpotencyScan
5. AqpotencySelectivity
6. Check Job Status
7. Check Job Results

Four of the seven share the Aqpotency prefix, with the endings Potency, Screen, Scan and Selectivity. AQCat stands alone, and the remaining two, Check Job Status and Check Job Results, both refer to jobs in their names. The plugin that supplies these tools gives access to SandboxAQ's Large Quantitative Models (LQMs), which the listing describes as combining physics-based simulation with machine learning for drug discovery and materials innovation.